**`continue: false` on `PreToolUse` and `PostToolUse` hooks**

`continue: false` in a Claude Code hook's JSON output ends Claude's turn after the hook runs. On `PreToolUse` and `PostToolUse`, the events that fire around each tool call, the stop applies even when the tool call fails, and even when the call completes while Claude is still streaming a response. There is one case where it doesn't apply: when the permission check refuses a `PreToolUse` call.